**Which MCP primitive covers writing files or posting to an API?**

*My server needs to support both, and I'm unsure how to classify them.*

Both belong under Tools. API POST requests and file writing are the very examples that the Model Context Protocol (MCP) specification, version 2026-07-28, gives for this primitive. Tools are executable functions, provided by an MCP server, that let a language model perform actions or retrieve information, and they are model-controlled: they are exposed to the LLM so that it can act. Sending a POST request and writing a file are both actions, which sets them apart from Resources (application-controlled data such as file contents or git history) and from Prompts (user-controlled templates such as slash commands or menu options).